An administrator may want users to have two models, Claude Sonnet 5 and Claude Opus 5, with neither going above high effort and each new conversation or session opening on Claude Sonnet 5 at medium effort. In Claude Desktop on third-party (3P), that takes Sonnet first in `inferenceModels`, a `maxEffort` on both entries, and two top-level keys. The plain JSON below suits a bootstrap server response or the Linux managed file.

```json
{
  "inferenceModels": [
    { "name": "claude-sonnet-5", "maxEffort": "high" },
    { "name": "claude-opus-5", "maxEffort": "high" }
  ],
  "defaultModelEffort": "medium",
  "alwaysStartWithDefaultModel": true
}
```